# Worked Example: A Scheduled Task That Signs In With a Saved Login

Dana is on a Max plan in the US and has access to Claude's saved logins beta, which is rolling out gradually on Pro, Max, and Ultra plans. She wants a scheduled task to check a supplier's website while she is away.

**Saving the login.** Dana asks Claude to look up an order on the site. A sign-in card appears, so she opens the form, types her details, checks "Save for next time," and selects "Continue." She chooses "Always allow" and then "Always allow and sign in."

**What she accepted.** In this mode Claude can sign in and act on her behalf on that one site without confirming first, which suits only sites where that autonomy is comfortable. The password is encrypted with a key Anthropic holds, and it stays usable even if she loses her passkey.

**The first run.** Her task uses the cloud browser, so it can use this login. The first time it needs to, Claude asks her to approve the login for that task. She can do so on the web, in Claude for Mac, or in Claude for iOS. The password is entered in a browser running on Anthropic's servers, as it would be under "Ask every time." Anthropic doesn't train its models on saved passwords.

**Later runs.** These usually proceed without a prompt, and Claude can act as Dana on the site in her absence. A new approval is required if she edits the task or the login, logs out of all devices, or goes about 45 days without using Claude.

**Stopping it.** Dana can switch the login to "Ask every time," remove the login, or delete the task.